# Checklist: signals and controls for a Claude security team

Each item pairs an operational question with the Claude feature that answers it.

- [ ] **Which uploads get stored?** File checks for Inference hooks give an organization's AI security server a say over some files that members upload on claude.ai. The server allows or denies a file before it is stored. The feature covers some files only and has been in beta for Claude Enterprise organizations since December 4, 2026.

- [ ] **Which sessions were active recently?** Poll the remote session list in the Compliance API. Setting `order_by=updated_at` along with `updated_at.gt` or `updated_at.gte` returns just the sessions with activity since the time you supply:

  ```
  order_by=updated_at&updated_at.gt=<time of previous poll>
  ```

- [ ] **Is our storage bucket healthy?** Anthropic runs a daily check on a bucket used as customer-owned storage. Organization webhooks, in beta, deliver `external_storage.failed` when the bucket fails that check and `external_storage.recovered` once it passes again. Handle both event types so that a failure alert can be cleared.

- [ ] **Which workspaces are on Enterprise Frontier Safeguards?** Enterprise Frontier Safeguards (EFS) is a beta Zero Data Retention offering for eligible organizations that use Claude's most capable models, on Claude Platform, Claude Platform on AWS, and Claude Models on Google Cloud (Anthropic managed). It sends Sealed Safety Data, meaning encrypted copies of prompts and responses, to a bucket in the customer's cloud account. Review the storage of every workspace. Any workspace on Anthropic-managed storage falls outside EFS, since in that case Anthropic holds its Sealed Safety Data.